The **Enforce verdicts** switch doubles as the manual reset for the Inference hooks circuit breaker in Claude Enterprise. The breaker trips when your AI security server, the endpoint that returns allow or deny verdicts, fails in a sustained way. Recovery by hand takes two steps in order: repair the server first, then turn **Enforce verdicts** back on. Changing Inference hooks settings needs the `organization:manage` permission, which only the Owner and Primary owner roles hold.